Read access alone isn't enough to answer a Safety Case, the investigation request that Anthropic sends in Enterprise Frontier Safeguards (beta). The answer is a file written to the Case bucket, so on Amazon S3 a reviewer who can already read needs two more permissions. One applies to the bucket's key and the other to the prefix for responses: `kms:GenerateDataKey` on the key, and `s3:PutObject` on `review-responses/*`.